An MCP implementation that needs to emit logs was given two options by the Model Context Protocol specification revision 2026-07-28. On stdio it can write to `stderr`, and it can also turn to OpenTelemetry. Both were suggested as the migration away from the protocol's own Logging feature, which that revision marked Deprecated. Logging still works in full while the deprecation window lasts, though newly written clients and servers should not adopt it.